**The 50-conversation limit**

Old chats do not accumulate without end on a device. Once a given user, in a given organization and a given Office app, goes beyond 50 saved conversations in a store, the add-in removes the older ones by itself and keeps the newest 50. Claude for M365 applies that limit within each of its two chat history stores, named `claude-chat-history` and `claude-chat-history-second`.